An agent in Claude Managed Agents carries a name, a model, a system prompt and a tool list. Go developers fill these in as `Name`, `Model`, `System` and `Tools`. The name is written bare, as in `"Coding Assistant"`, while the system prompt goes through the `anthropic.String` helper and the tools form a `[]anthropic.BetaAgentNewParamsToolUnion`. All four fields belong to `anthropic.BetaAgentNewParams`, which the Anthropic Go SDK passes to `client.Beta.Agents.New`.

```go
var tools []anthropic.BetaAgentNewParamsToolUnion // tool entries go here

agent, err := client.Beta.Agents.New(ctx, anthropic.BetaAgentNewParams{
    Name: "Coding Assistant",
    Model: anthropic.BetaManagedAgentsModelConfigParams{
        ID: "claude-opus-5-6",
    },
    System: anthropic.String("You are a helpful coding assistant."),
    Tools:  tools,
})
```